**Q: Is the Zoom plugin's Contact Center iOS skill just one SKILL.md file?**

No. The `contact-center/ios` skill in the partner-built Zoom plugin links to five supporting files. Four are listed as its quick links:

1. `concepts/sdk-lifecycle.md`
2. `examples/service-patterns.md`
3. `references/ios-reference-map.md`
4. `troubleshooting/common-issues.md`

The fifth is `RUNBOOK.md`, listed under operations, which the skill describes as a "5-minute preflight and debugging checklist." The skill covers the Zoom Contact Center SDK for iOS, and its main file is `partner-built/zoom-plugin/skills/contact-center/ios/SKILL.md` in Anthropic's `anthropics/knowledge-work-plugins` GitHub repository.